Kofi, newly in charge of his insurer's Claude Enterprise account, has been told to restrict access to approved networks by the end of the month. He wants to know who actually switches the restriction on and what he must prepare.

The feature is IP allowlisting, available for Enterprise plans only, and enabling it goes through Anthropic. First, Kofi compiles a list of all necessary CIDR ranges, which are blocks of IP addresses written like `10.0.0.0/8` or `2001:db8::/32`. It should cover offices, VPN exit points and other approved access points, because leaving out a required range could lock users out of Claude. Then he shares the list with his Anthropic Contact or the Anthropic Support team. They can add the ranges to the account's allowlist, which enables the feature.